Missing rows and wrong entries both count against a research agent when its output is a large table judged for completeness and accuracy. One of the benchmarks behind Anthropic's Claude Platform cost measurements grades broad web research in this manner. Its paper is arXiv:2508.07999, published in 2025 by Wong et al. with the title "WideSearch: Benchmarking Agentic Broad Info-Seeking," and the benchmark goes by WideSearch.